**Just started with Ruby and Claude. Rather than a dozen rescues, what are the few general error classes?**

Four classes in `Anthropic::Errors` cover the Ruby SDK broadly. `APIStatusError` catches every error response and an error event inside a stream; compare its `status` for a status with no class, such as 402. `APITimeoutError` means the SDK stopped waiting. `APIConnectionError` catches every connection failure, including that client timeout and a connection that drops in mid-stream. `APIError` catches all of them.

```ruby
begin
  # Claude API call
rescue Anthropic::Errors::APIStatusError => e
  warn "billing problem" if e.status == 402
rescue Anthropic::Errors::APITimeoutError
  # must precede APIConnectionError
rescue Anthropic::Errors::APIConnectionError
  # other connection failures
end
```

When you inspect an error, remember that its `error_code` and `type` are symbols.